Waiting for a first incremental update before handling a content block is unsafe in a Claude Messages API stream, because some blocks come complete and are never followed by a `content_block_delta` event. This applies to results from server tools (`web_search_tool_result` is one example) and to the block sent at each model boundary of a server-side fallback, named `fallback`. It also applies to `redacted_thinking` blocks, with one exception: the case where token estimates were asked for.